# Self-Test: Will This Claude API Thinking Request Be Accepted?

Each case gives a model and a `thinking` value sent through the Anthropic Python SDK. Predict the outcome before reading the answer. The parameter `budget_tokens` sets a fixed thinking budget, and adaptive thinking is the mode that uses no such budget.

**1. Claude Haiku 5.5 with `budget_tokens` set to 2048.** The request returns a 400. Claude Haiku 5.5 supports only adaptive thinking, which is already on by default.

**2. Sonnet 4.6 with a fixed budget.** The parameter is deprecated on Sonnet 4.6 and Opus 4.6 rather than removed. Switch to `{"type": "adaptive"}`, the form to use on Opus 4.6+, Sonnet 4.6+ and Fable / Mythos 5/5.1/5.2.

**3. Opus 4.7 with a fixed budget.** This returns a 400, because `budget_tokens` is removed on Opus 4.7+, Sonnet 5+ and Fable / Mythos 5/5.1/5.2.

**4. An older model without adaptive thinking, `{"type": "enabled", "budget_tokens": 4096}`, `max_tokens=4096`.** The shape is right, but the numbers break the rule. The budget must be less than `max_tokens` and at least 1024.

**5. Which exception reports a rejected request?** A bad request raises `anthropic.BadRequestError`, with details in `e.message`. Other failures have their own types: `anthropic.AuthenticationError` for an invalid key, `anthropic.PermissionDeniedError` for missing permissions, `anthropic.NotFoundError` for an invalid model or endpoint, `anthropic.RateLimitError` for rate limiting, `anthropic.APIStatusError` for general status errors and `anthropic.APIConnectionError` for network errors.